With a client meeting an hour away, a private equity associate receives a populated deck that has passed its automated visual checks. He wonders whether he can forward it without opening it himself.

The pitch-deck skill in Anthropic's anthropics/financial-services repository, which fills investment banking PowerPoint templates, advises a review first. The final step of its quality checklist tells Claude to recommend that the user validate the deck in Microsoft PowerPoint before distribution. The skill uses LibreOffice for validation, and LibreOffice may render the file differently. That validation catches structural issues such as missing content and broken tables, but it cannot catch font substitution, subtle alignment shifts or gradient problems.

The skill requires this statement with every delivery:

> "This file was validated using LibreOffice. Please review in Microsoft PowerPoint before distribution, as rendering differences may exist."

The associate should open the file in PowerPoint and review it before sending.